**I started Claude Code with `--restricted` and `@`-mentioned a file, but it never showed up in the conversation. I have no deny rule for it. What happened?**

Attachments follow the same read limits as Claude's file reads in that session. In a `--restricted` session, Claude Code leaves an attachment out when it comes from a path where the flag refuses Claude's file reads. Turning on the setting `permissions.blockReadsOutsideWorkingDirectories` has the same effect for the paths where that setting refuses reads.

Four kinds of attachment are affected: `@`-mentioned files or directories, images whose path you paste or drag into the terminal prompt, files re-read after changing on disk, and the selection and open-file context from a connected IDE. This filtering is in addition to whatever your `Read` deny rules already exclude.